**We're switching from `ANTHROPIC_BASE_URL` to `inference.provider: gateway`. Does the rule about gateway-added cache breakpoints stay the same?**

It changes with the provider. On a self-hosted Claude Managed Agents server, the number of `cache_control` breakpoints that your model gateway may add to model calls is:

| Provider | Breakpoints the gateway may add |
| --- | --- |
| Default (`anthropic`), reaching the gateway through `ANTHROPIC_BASE_URL` | None |
| `gateway` | At most one |

Your move therefore raises the limit from zero to one. Some turns can fail if the gateway adds more than the provider allows. Check what the gateway inserts and set its caching behavior before you restart the servers.